Hannah administers developer tools at a small company, and the team's plugin catalog has just moved to a new home. She has corrected the location in her settings and is about to delete the previously downloaded copy by hand so the change takes hold.

Claude Code notices the edit on its own. Marketplaces, the places plugins are installed from, are declared in settings under `extraKnownMarketplaces`. After a session starts, Claude Code runs a background check on those declared marketplaces. When the source of one has changed in settings, it re-fetches that marketplace from the new source.

Timing matters here. Plugins load at session start from `installed_plugins.json` and the cache without touching the network, so the re-fetch follows startup. Hannah should save the new source in settings, start a session, and let the background check pull from the new location.